Consider a tab whose name contains a double quote or a backslash. Adding your own escape characters is a mistake, because the Claude API escapes both on rendering and the result would be escaped twice. Shortening or removing a name that looks suspicious is a different matter and is still worth doing, since Claude reads it and it comes from the page. The API also quotes and escapes the equally untrusted `url`, `path`, and `error` of download entries. This handling applies to tab `title` values in the browser use tool's `browser_state` block (`browser_toolset_20260801`).